**Q: Our CI job runs Claude Code and has to continue a conversation from our other organization. It gets a 403. What credentials should the job use?**

Start by unsetting any key or token from another organization, because it can override your other credentials. The 403 error can occur on any model when Claude Code or the Claude Agent SDK continues a conversation from another organization, and it takes a credential from the originating one. For a workload such as a CI job or a server, use that organization's Workload Identity Federation settings. On your own machine, sign in to that organization instead. With no sign-in or federation settings for it, use one of its Developer API keys. Without any access to it, start a new conversation.